While testing a support app, a QA engineer at a utility company finds notes from one customer appearing under another, and old data lingering after the work is over. The app is a Zoom Contact Center web integration.

The Zoom plugin, a partner-built Claude plugin in Anthropic's knowledge-work-plugins repository, gives a three-part state strategy in its reference "Web Lifecycle and Event Model":

- Key all session data by `engagementId`, so each engagement's data is stored under its own identifier.
- Keep event handlers re-entrant and idempotent. A re-entrant handler can safely be entered again before an earlier run finishes, and an idempotent one gives the same result when it runs more than once.
- Treat the `end` status as the cleanup boundary, the point at which an engagement's state is cleaned up.

He files one bug for notes stored without `engagementId` and another for missing cleanup at `end`.